`beta/sessions/events` in the Claude API reference holds both refusal schemas for Claude Managed Agents session events. One is named `beta_managed_agents_session_refusal`, and the other is `beta_managed_agents_session_refusal_stop_details`. Consult them when you need the fields that describe a turn declined by a safety classifier. Such a turn is reported by the `session.status_idle` event and counts as refused when `stop_reason.type` or `stop_details.type` is `refusal`.